**Q: My understanding is that `claude plugin validate` is the authoritative pre-PR check for claude-for-legal. Correct?**

Yes. The CLAUDE.md of anthropics/claude-for-legal labels marketplace and per-plugin schema validation the "source of truth". The repository follows the conventions that `anthropics/claude-plugins-official` enforces in CI, and contributors are asked to run equivalent checks locally before they open a pull request. Schema validation has three targets: the marketplace manifest, every top-level directory holding a `.claude-plugin/plugin.json`, and the CoCounsel vendor plugin.

```bash
claude plugin validate .claude-plugin/marketplace.json
for d in */; do [ -f "$d/.claude-plugin/plugin.json" ] && claude plugin validate "$d"; done
claude plugin validate external_plugins/cocounsel-legal
```

The loop picks up the first-party plugin directories, and the last line validates `external_plugins/cocounsel-legal` by name.